**Q: How do I get one-line answers from the Claude API instead of essays?**

Prompt for it. Tell Claude exactly what a complete answer looks like, ideally with an example, and keep `max_tokens` generous, because the model never sees that ceiling and is merely cut off when it hits it. This Python call, adapted from the Claude Cookbook, shows the approach, where `MODEL` is your model string and `claim` is a dict with `id` and `summary`:

```python
r = client.messages.create(
    model=MODEL,
    max_tokens=4096,
    messages=[{
        "role": "user",
        "content": (
            f"Claim {claim['id']}: {claim['summary']}\n\n"
            "Respond with exactly one line and nothing else:\n"
            "DECISION: <APPROVE|DENY|SUPERVISOR|FRAUD> | AMOUNT: $<n> | REASON: <≤20 words>\n"
            "Example — DECISION: APPROVE | AMOUNT: $3700 | REASON: covered collision, "
            "clean history, within authority."
        ),
    }],
)
```

Prompting this way targets the visible response. To cut reasoning tokens, use effort.